The `vault_ids` argument of `client.beta.sessions.create`, in the Python SDK for Claude Managed Agents (beta), takes a list of vault IDs. A vault is a preregistered collection of credentials, and the session uses it to authenticate to the agent's Model Context Protocol (MCP) servers. In this call, `client` is the SDK client, and `agent`, `environment` and `vault` are objects created beforehand:

```python
session = client.beta.sessions.create(
    agent=agent.id,
    environment_id=environment.id,
    vault_ids=[vault.id],
)
```